Custom properties and policies automate a nonprofit's donation pipeline, and they can be managed from Claude. On the policy side, the listed tools include `add_policy_section`, `add_policy_clause` and `delete_policy`; on the property side, they include `create_property`, `assign_property`, `delete_property`, `create_enum_option`, `bulk_create_enum_options` and `delete_enum_option`. The plugin whose Claude marketplace listing shows these nine tools is Chariot.